**Q: I'm new to the code-review plugin and reading through its `/code-review` command. What are links to code supposed to look like in the inline comments Claude leaves, and why is it so particular?**

The `/code-review` command, part of the code-review plugin in anthropics/claude-plugins-official, tells Claude to follow one GitHub link format precisely whenever an inline comment points at code. The shape is:

```
https://github.com/<owner>/<repo>/blob/<full git sha>/<file path>#L[start]-L[end]
```

The command gives this concrete example:

```
https://github.com/anthropics/claude-code/blob/c21d3c10bc8e898b7ac1a2d745bdc9bc4e423afe/package.json#L10-L15
```

In that link, the long string after `blob/` is the full git sha, which identifies the commit, and the ending selects lines 10 to 15 of `package.json`. The command's stated reason for the strictness is rendering: if the format isn't followed precisely, the Markdown preview won't render correctly.